A boatyard's design assistant on Claude Fable 5 shows an "in progress" badge beside hull-drag simulations. The badge disappears whenever the simulator posts an interim note, although the job has minutes left. The developer needs a precise rule for when it turns on and off.

Async tools on the Claude Messages API define one. A call is an async call only when its first result, the one in the `user` message right after the call, is a `tool_result` block with `status: "running"`. A call whose first result is any other `tool_result` block has already ended.

Once async, the call counts as running until its final result is in `messages`. Progress updates, which are later results that also carry `status: "running"`, leave it open. So the badge turns on with that first running result, ignores interim notes, and turns off when the final result joins the conversation.